**Setting the base URL from the environment in anthropic-sdk-java**

Supplying the client's base URL through an environment variable became possible in Anthropic's Java SDK on 2025-04-30. The same release hardened pagination so that it coped with missing data. Both changes date from the 1.x line, before the breaking 2.0.0 release of 2025-05-22, and the version that introduced them was 1.3.0.